**Keeping cache hits while a conversation's settings change**

Because the Claude API prompt cache is a prefix match, an edit near the front of a request discards cached work behind it. Swapping a tool, rewording the system prompt, changing `effort`, or deleting last turn's reminder all cause such a loss. Placing the same change later, inside `messages[]` beyond the cached prefix, avoids it. These relocated versions are the cache-preserving forms. Before relying on one, check two things for that specific form: whether the model supports it and which beta header, if any, it requires. Claude Opus 4.8, for instance, supports mid-conversation tool changes but is not listed for the effort form.